A growing pile of orphaned agents, together with creation latency paid again on each run, points to one mistake in Claude Managed Agents (beta) code. Agents are persisted objects meant for reuse across sessions, so making another one per run gains nothing. The cause is an `agents.create()` call placed where it executes on every invocation. Moving it to one-time setup and loading the saved agent ID avoids both costs.